Claude for Excel lets users work with Claude directly in a spreadsheet, and it is available on all paid plans. After Claude creates a financial model, the user can download the file and open it in Excel. There, Claude for Excel gives instant explanations of any formula, tests scenarios without breaking dependencies, and traces errors to their source. Claude provides cell-level citations for every calculation.